`/feed-issues` is a command in the Windsor.ai for Shopping Feeds plugin for Claude. It lists the Google Merchant Center products that are disapproved, demoted or pending. The results are grouped by issue, and every issue comes with the number of products it affects and the fix for it.

```
/feed-issues
```